Even a small edit, like a new OAuth scope on a Google service account credential, must come with the secret. The beta Claude Tag API for Claude Enterprise organizations rejects a changed `auth` setting without it, returning `400` and `credential_auth_required`. Send `key` for `gcp_service_account_key`, or `private_key` for `oauth2_jwt_bearer`, and expect it to take the place of the stored secret. On these two types, `auth` fields that you omit stay as they are, while an optional field sent as `null` is reset.